An HR business partner at a biotech has watched the senior group overseeing AI make sound decisions that never seem to reach the labs. He is looking for people who can carry the effort further down.

Anthropic's Enterprise AI Transformation Guide for Life Sciences recommends identifying and empowering AI implementation champions at every level, beyond the steering committee. It describes four kinds: respected managers who influence their peers, technical experts who understand both legacy systems and AI, early adopters who bring energy, and thoughtful skeptics whose questions surface real risks.

The guide also specifies what champions should receive: extra training, direct access to leadership, and recognition that makes their advocacy visible across the organization. The HR partner would look for all four types, doubters included, and arrange those three forms of support.